An expiry field that shows up in some Claude Files API responses and is missing from others points to the old beta header. With that header, `files-api-2025-04-14`, the response includes `expiresAt` only for files that were given an expiry. The recommended route in the Anthropic PHP SDK (0.43.0 or later) is `$client->files` without any beta header, where a file that has no expiry reports `expiresAt` as `null`. Given `$file`, the result of an upload, this line handles both a date and `null`:

```php
echo $file->expiresAt?->format(DATE_ATOM), "\n";
```